**`MAX_EDGE` and `MAX_TOKENS` in the Claude Cookbook zoom tool**

`MAX_EDGE` and `MAX_TOKENS` are the Python constants that hold the image limits of the model in use. `MAX_EDGE` is the longest permitted side in pixels, and `MAX_TOKENS` is the cap on visual tokens, counted at one per 28×28-pixel patch. The zoom tool ships with the values for high-resolution-tier models such as claude-fable-5 and claude-sonnet-5:

```python
MAX_EDGE = 2576    # high-resolution tier; use 1568 for standard-tier models
MAX_TOKENS = 4784  # high-resolution tier; use 1568 for standard-tier models
```